Anyone adding, listing or removing workspaces on a federation rule through the Claude API's beta organization endpoints cannot use an Admin API key, since those endpoints do not accept one. Two routes supply a valid credential instead: a workload identity federation (WIF) rule, or the command `ant auth login --scope org:admin`. Either route yields what the endpoints ask for, an OAuth access token with the `org:admin` scope.